# Worked Example: A Dependency Slips

Suppose a product manager learns that another team's work, on which a planned dashboard depends, will arrive late. The roadmap-update skill, part of the Product Management plugin in Anthropic's anthropics/knowledge-work-plugins repository, exists to update, create or reprioritize a roadmap. It is called with `/roadmap-update` plus a description of the update, so the manager might type:

```
/roadmap-update The dashboard's dependency is late; move its dates and mark it blocked
```

**Establishing the starting point.** This manager has no project management tool connected, so the skill directs Claude to ask for the roadmap to be described, pasted or uploaded. A screenshot would do, and so would a list, table, spreadsheet or prose description. Had a project tracker been connected, Claude would instead be told to pull items with their statuses, assignees and dates, pick out those overdue, at risk or recently completed, and surface any without clear owners or dates.

**Changing the status.** Six statuses are available: not started, in progress, at risk, blocked, completed and cut. Because the manager chose "blocked", the skill has Claude ask two things: what the blocker is, and what the mitigation plan is. The same questions apply to an item marked "at risk".

**Moving the dates.** The skill tells Claude to ask why a timeline is shifting, and it lists scope change, dependency slip and resource constraint as reasons. Here the answer is a dependency slip. Claude is then to identify downstream impacts on items that depend on the dashboard, and to flag any item that the move pushes past a hard deadline.